Keeping output inside token limits is the reason Anthropic's clinical-trial-protocol skill confines one stage of its workflow to Sections 8-11 of the protocol. That same stage cannot finish its sample size calculation unattended, because the calculation is interactive and depends on what the user supplies. The stage in question is Step 4, Clinical Protocol Operations and Statistics, of the skill distributed in the healthcare plugin of the anthropics/healthcare repository.